# Worked example: a new MCP tunnel release through Argo CD

A platform team runs an MCP tunnel for Claude Enterprise under the default name `mcp-tunnel` and deploys it with Argo CD 3.1. A new release is out, and Priya takes the ticket.

She opens the tunnel's page in claude.ai first, to rule out a research preview tunnel. The page has a **Connect tokens** section and shows neither a **Beta** badge nor a **Beta token**. Had it shown either Beta label, or lacked that section, she would have read the guidance on upgrading from research preview before doing anything else.

Because this is a new release and not only a values edit, Priya begins with the upgrade procedure. It verifies and prepares the release, and then hands over to the steps for applying a change. She leaves the chart setting in the Argo CD Application untouched until the upgrade's checks pass.

With the checks passed, she edits the values in the Application and sets the chart's digest in `targetRevision`, the method for Argo CD 3.1 or later. A second cluster runs an earlier Argo CD version, so she notes the other method for it: copy the verified chart to a registry that the team controls and that has immutable tags, and set its exact version.

Next she starts a manual sync and watches the rollout with two commands, in this order:

```bash
kubectl -n mcp-tunnel rollout status deployment/mcp-tunnel
kubectl -n mcp-tunnel get pods -l app.kubernetes.io/component=gateway
```

These are the same two commands that Helm and `kubectl apply` installs use.